**Which Remesh connector tools fetch a conversation's content or export its data?**

Seven tools in the Remesh connector for Claude cover retrieval. For conversations and their messages, the Claude marketplace listing names `get_conversation`, `get_conversation_messages`, `get_message` and `get_conversation_meta_stats`. Questions and audience segments are covered by `get_basic_question_info` and `get_basic_segment_info`. Exporting has its own tool, `export_conversation_data`. A conversation here is Remesh's research format, a structured session with hundreds of real participants at once that combines open-ended responses with polls and rankings. Because access is permissioned through your Remesh account, you only see the workspaces and conversations that your account can access.